A program manager drafting an ownership chart for a Claude Enterprise rollout wants a filled-in example to compare against. Claude Academy's deployment course supplies one in its example company, Pluto, with a reason for each choice:

- **Structure & Identity** belongs to the IT lead, who holds Pluto's Owner role, runs its identity provider and knows what the directory can express.
- **Governance** belongs to the AI Center of Excellence (CoE) lead, since the CoE owns change management and enablement. The IT lead holds the settings behind it.
- **Spend** belongs to the CFO's delegate, who holds the budget line that the rollout draws on.
- **Visibility** belongs to the risk lead for Payments & Trust, who answers for data risk under Pluto's financial regulation.

Access stays with the IT lead, and the risk lead co-signs connector grants that write. The manager should copy the reasoning, since titles vary between companies.